# Code review: a Claude Code plugin cleanup script

The script below runs unattended, with no TTY, and uses the `claude plugin` shell commands to remove a plugin and a marketplace.

```bash
claude plugin uninstall formatter@your-marketplace --prune --json
out=$(claude plugin marketplace remove "$NAME" --json)
echo "$out" | tail -n 1
```

**Line 1: incompatible flags.** `--prune` additionally removes auto-installed dependencies that no remaining plugin needs, and `--json` can't be combined with it. Pruning also asks for confirmation. The `-y, --yes` flag skips that prompt and is mandatory with `--prune` whenever stdin or stdout isn't a TTY, as here. Pick one of these:

```bash
claude plugin uninstall formatter@your-marketplace --prune -y
claude plugin uninstall formatter@your-marketplace --json
```

The second form prints the same result object as `claude plugin install --json`, carrying uninstall's own fields. `update`, `enable` and `disable` do likewise. Don't assume that the object always arrives: a usage error such as an invalid `--scope` yields no result line, only a reason on stderr and exit code `1`.

**Lines 2 and 3: right line, missing check.** Taking the last line of stdout is correct. With `NAME=your-marketplace`, it reads:

```json
{"command":"marketplace-remove","outcome":"ok","marketplace":"your-marketplace","message":"Successfully removed marketplace: your-marketplace"}
```

Of these fields, `command`, `outcome` and `message` are the regular ones. `marketplace` and `failureCode` (a reason code such as `invalid_source`) appear only when they apply, so later parsing should treat them as optional. The sibling subcommands report `marketplace-add` and `marketplace-update` in `command`.

The script never looks at the exit status. If `NAME` is the reserved name `anthropic-plugin-directory`, `marketplace remove` (and `marketplace add`) can print no result line at all. Save the status right after the call:

```bash
out=$(claude plugin marketplace remove "$NAME" --json)
status=$?
```